Anthropic's Legal and Operations plugins for Claude Cowork each package connectors to work systems with skills for repeatable tasks. The Legal plugin includes Box, Egnyte, DocuSign, Slack and Atlassian, along with skills for contract review, NDA triage, signature requests and vendor checks. The Operations plugin includes Jira, Asana and Notion, along with skills for vendor reviews, process documentation, change requests and capacity planning.